**`ant apply .` and recursive walks**

Given `.` or any directory, the Anthropic CLI's `ant apply` descends through every level beneath it and applies each file that resembles a Managed Agents resource. The resemblance test also matches foreign files: Claude Code plugins, conda's `environment.yml` and Kubernetes `deployments/` folders share those names. Listing individual files keeps the run narrow, and a directory argument is best reserved for when the whole tree is actually wanted.

```sh
ant apply agents/summarizer.md environments/cloud.yaml   # named files
ant apply .                                              # whole tree, any depth
```